Anomalies that fit none of a team's written rules, and behaviors that seem normal one by one but unusual in aggregate, are the kinds of patterns Anthropic said Claude agents could actively hunt for without a detection rule triggering first. Anthropic called this continuous exploration and presented it as a future direction that the architecture supports. When Anthropic described the idea, the platform concerned, CLUE (Claude Looks Up Evidence), still worked reactively, with Claude beginning an investigation after an alert fired.